The `/architecture` skill in Anthropic's Engineering plugin creates Architecture Decision Records (ADRs) and evaluates system designs, and for deeper method it refers to a second skill. That separate skill is named `system-design`. The pointer names three subjects on which `system-design` offers detailed frameworks: requirements gathering, scalability analysis and trade-off evaluation. The Engineering plugin is published in the anthropics/knowledge-work-plugins repository on GitHub.